To get a C++ program on Windows into a Zoom Video SDK session, a developer works in a fixed order. SDK initialization comes first, followed by registering the delegate that handles callbacks. The join call is then made with `audioOption.connect = false`, the Windows message loop runs, and audio is connected only once `onSessionJoin` fires. This order is the short summary given by the Session Join Pattern example, part of the Windows Video SDK skill in the partner-built Zoom plugin for Claude, which lives in the anthropics/knowledge-work-plugins repository on GitHub.